`client.user_profiles.delete()` in the Anthropic Python SDK deletes a Claude Platform user profile, the record you create for an end customer. It takes the profile's `uprof_` ID, held here in the variable `profile_id`:

```python
client = anthropic.Anthropic()

deleted = client.user_profiles.delete(profile_id)

print(deleted.id)
```

The response repeats the ID of the deleted profile, which is what `deleted.id` prints, and it carries `"type": "user_profile_deleted"`.